`/setup-vertex` is a Claude Code command that reopens the wizard for Google Cloud's Agent Platform (formerly Vertex AI). It can be run at any time after signing in:

```
/setup-vertex
```

Within the reopened wizard, a user can change credentials, project, region or model pins. When the wizard reaches its model pin step, it begins with the models that are currently pinned.